**Self-hosted Claude Managed Agents: where model requests go**

Self-hosted Claude Managed Agents lets the customer choose where requests to Claude are sent. As Anthropic described the private beta on November 12, 2026, model requests can go to Anthropic directly, to the customer's cloud provider, or to the customer's own gateway. The cloud provider options named are Amazon Bedrock, Google's Agent Platform, and Microsoft Foundry.